A ski resort's snow-report service runs unattended at dawn. Claude gathers conditions from the web, and the developer wants interrupted runs to carry on by themselves yet fail loudly instead of looping forever.

The interruption is `stop_reason: "pause_turn"`, returned by the Claude API when the server-side loop behind tools such as web search or code execution reaches its iteration limit. A bounded resume loop in Python covers both goals:

```python
for _ in range(5):
    if response.stop_reason != "pause_turn":
        break
    messages.append({"role": "assistant", "content": response.content})
    response = client.messages.create(
        model="claude-opus-5-6", max_tokens=16000, messages=messages, tools=tools
    )
if response.stop_reason == "pause_turn":
    raise RuntimeError("giving up: turn still paused after 5 resumes")
```

Each pass appends the paused response unchanged and sends another request. The `range(5)` cap prevents an infinite loop, and the final check raises an error if the turn is still paused. Once a response has a container, add `container=<last container.id>` to the call. The block belongs right after every request, ahead of other `stop_reason` checks.